**First script with the Anthropic Python SDK. I see `"role": "user"` in `messages`. Is that where I tell Claude to act as a Python expert?**

No, those are different things. The `"role": "user"` field marks the message as the user's turn. The role you want Claude to play belongs in the system prompt, which you pass through the `system` parameter of the Messages API call, `client.messages.create`. This example calls Claude Opus 5.6:

```python
client = anthropic.Anthropic()

message = client.messages.create(
    model="claude-opus-5-6",
    max_tokens=1024,
    system="You are a helpful coding assistant specializing in Python.",
    messages=[
        {"role": "user", "content": "How do I sort a list of dictionaries by key?"}
    ],
)

print(message.content)
```

One sentence in `system` is enough to focus Claude's behavior and tone.